**Q: If I send an image from the fakechat browser page, it gets saved to disk and the session is told the path. Do I have that right? What about files going the other way?**

That's correct. In the fakechat plugin for Claude Code, inbound images and files are saved to this folder:

```
~/.claude/channels/fakechat/inbox/
```

The path is included in the notification, so the session learns where the file was saved.

Outbound files, the ones sent from the session to the browser, are handled differently. They are copied to `outbox/` and served over HTTP. A file is sent through the optional `files` parameter of the `reply` tool, which takes an absolute path (50MB), and it appears as `[filename]` under the message text.